**Before, during, after: three periods in the life of Claude Compliance API data**

An organization that turns the Claude Compliance API off and later on again divides time into three periods. Four kinds of data are affected, and each passes through those periods in its own way.

*Activity Feed events* are the organization-wide record of activity. Events from the first period survive, because turning the Compliance API off deletes none of them. The middle period produces no record, and that activity can't be recovered. In the third period, recording starts again at the moment of re-enabling.

*Access Transparency events* exist only for organizations enrolled in Access Transparency. Their recording continues through the middle period without interruption. What the organization loses is the ability to read them, and the Activity Feed returns them once the third period begins.

*Local session transcripts* concern Claude Enterprise organizations. Transcript content isn't captured during the middle period. Capture restarts with the third period and runs forward only, so content from the off time stays missing permanently.

*Plugins, connectors, and connector requests* are read through the Admin API by keys with the `read:compliance_org_data` scope. Those reads stop working in the middle period, and keys can perform them again in the third.

Suppose an enrolled Claude Enterprise organization disables the Compliance API on a Monday morning and restores it on Wednesday morning. On Thursday its Activity Feed holds last week's events and Tuesday's Access Transparency events, but no other activity from Tuesday. Local session transcript content from Tuesday was never captured, while connectors are readable through the Admin API again.